**Managing one site's Dial by Name Directory in Zoom Phone**

When directory changes should target a specific site in Zoom Phone, the request goes to a path that includes the site's ID:

```
/phone/sites/{siteId}/dial_by_name_directory/extensions
```

Sending POST adds users to that site's directory, DELETE removes them and GET lists them. The Zoom Phone API marks these operations with a `BySite` suffix: `AddUsersToDirectoryBySite` for POST, `DeleteUsersFromDirectoryBySite` for DELETE and `ListUsersFromDirectoryBySite` for GET.